"The scratch files disappear when the request ends, right?" a new contributor asks while reading a brewery's batch-tracking bot. In that bot, Claude Opus 5 writes a script that pulls fermentation readings from a custom tool, saves them to files, and reports the outliers.

The assumption isn't safe. The bot uses programmatic tool calling, which lets Claude call tools from code, and that feature is built on code execution containers. Container data, including execution artifacts and outputs, is retained for up to 30 days. For that reason the feature is not eligible for zero data retention (ZDR).

The status covers requests to `/v1/messages` that use the `code_execution` tool, which programmatic tool calling requires at version `code_execution_20260120` or later. The maintainer adds a code comment next to that request stating both points: retention of up to 30 days, and not ZDR eligible.